Priya runs her Node-based MCP server with extra logging switched on, but when she starts it through a testing tool the detailed log lines never appear. Her command was `mcp-inspector node build/index.js --verbose`, and the server behaves as if it had never been given the flag.

That is exactly what happened. For a stdio MCP server, meaning a server that the MCP Inspector spawns as a process, the Inspector takes everything positional as the command line to run. A flag such as `--verbose` is parsed by the Inspector itself unless a separator marks it as the server's, so it never reaches the server.

The fix is to put `--` before any arguments meant for the server:

```bash
mcp-inspector node build/index.js -- --verbose --config /etc/myserver.conf
```

Here `node build/index.js` is the process that the Inspector spawns, and both `--verbose` and `--config /etc/myserver.conf` are handed to the server.